Running more coding tasks at the same time was the goal behind a desktop release that Anthropic shipped on April 14, 2026. Several additions served that goal: a sidebar that manages multiple sessions, a workspace whose layout is arranged by drag-and-drop, and a terminal and file editor integrated into the app, along with improvements to performance and quality of life. That release was the redesign of the Claude Code desktop app.